**Can I delete my timer code now?**

I just added `max_wait_seconds` to the wait tool entry for async tools (Claude Messages API, `claude-sonnet-5-6`), so my own timeout logic looks redundant.

**Answer:** Keep it. The API tells Claude the value of `max_wait_seconds` and does nothing more with it. While your application leaves a `wait` call unanswered, no request is open, the API holds no connection, and it measures no timeout. Your timer is the only thing that ends a wait at the limit.

The same goes for `timeout_seconds`, an optional input that Claude can set on a call to the wait tool (`wait_20261101`) to limit that one wait:

```json
{ "type": "tool_use", "id": "toolu_02", "name": "wait", "input": { "timeout_seconds": 120 } }
```

The API doesn't act on that value either.